**Q: On Claude Models on Google Cloud (Anthropic managed), what actually triggers the data retention exemption after our Enterprise Frontier Safeguards application is approved?**

The trigger is the organization's use setting. As soon as an eligible organization is set to internal use, it has the exemption, and Claude Platform on AWS works the same way. The exemption allows an organization that already has Legacy zero data retention (Legacy ZDR) to use supported Covered Models, the models that require data retention, under Legacy ZDR.

On these two platforms, the Verification Portal's setup for Enterprise Frontier Safeguards (in beta) doesn't ask about use, so request the setting from your Anthropic account team or support. Eligibility also requires that HIPAA readiness isn't turned on for the organization.